**Q: I figured one `relay authenticated` line in the logs was enough to call our Helm-based Claude Enterprise MCP tunnel connected. Is there more to look at?**

There are three conditions, and all must hold. Each gateway pod has to show `2/2` in the `READY` column. The `relay authenticated` lines in the tunnel client's log, which signal that Anthropic accepted the connect token, have to list your route names. Finally, no line containing `at capacity` may appear. These commands cover all three:

```bash
kubectl -n mcp-tunnel get pods -l app.kubernetes.io/component=gateway
kubectl -n mcp-tunnel logs -l app.kubernetes.io/component=gateway -c tunnel-client --prefix --tail=-1 |
  grep -E "relay authenticated|at capacity"
```

Once they pass, test the tunnel with a tool call.